**`created_by_user_id` versus `principal_ids[]`**

`created_by_user_id` and `principal_ids[]` are two different filters on the Claude API's beta List API Keys endpoint, `GET /v1/organizations/api_keys`. The first is a string that matches the ID of the User who created the key. The second is an array of strings that matches the ID of the user or service account the key acts as. This request filters by creator:

```bash
curl "https://api.anthropic.com/v1/organizations/api_keys?created_by_user_id=user_01WxYzAbCdEfGhJkMnPqRsTu" \
    -H 'anthropic-version: 2026-10-21' \
    -H "Authorization: Bearer $ANTHROPIC_API_KEY"
```